**Planning ahead to keep a record of Claude Tag edits**

An organization about to roll Claude Tag out to several Slack channels may want to look back later at what was changed. Some edits will be made by hand in claude.ai and others by the beta Claude Tag API, available to Claude Enterprise organizations. One Activity Feed query covers both, because the two routes produce identical events apart from a few cases such as replacing a secret. The record exists only for the time when the Compliance API is on, so it has to be turned on before the rollout starts and stay on throughout.